Two brothers are building a do-it-yourself home repair app in which Claude Sonnet 5.6 (`claude-sonnet-5-6`) answers questions about leaky taps and loose tiles. One of them spends an evening typing risky questions into a test build, and afterwards wonders what testing Anthropic itself did before releasing the model on December 21, 2026.

The document he wants is the system card. For Claude Sonnet 5.6, the system card records the model's safety evaluations and the deployment decisions made about it. Anthropic publishes it at https://www.anthropic.com/document/claude-opus-5-6-sonnet-5-6-system-card. Two similar-sounding resources serve other purposes: the announcement is the launch post on anthropic.com, and the published system prompt is the prompt the model uses on claude.ai and the Claude apps. For safety evaluations, the brothers should open the system card and read it alongside the results of their own trial questions.